The FiftyOne plugin for Claude has a set of model skills with two jobs. The first is running Zoo models for three kinds of task: detection, classification and segmentation. The second is evaluating the results, which the skills do with mAP, precision, recall and confusion matrices. The plugin works with FiftyOne, the open-source platform by Voxel51.